**Adspirer Social Ads: an autonomous agent with human approval**

Adspirer Social Ads is a paid social advertising agent that can be added to Claude from the Claude marketplace, where it is listed at claude.com/marketplace/plugins/adspirer-social-ads-connector. It covers Meta Ads, meaning advertising on Facebook and Instagram, and TikTok Ads. The listing calls it an AI performance marketer that "works like a member of your team."

The agent has full read and write access to campaigns. With that access it plans social advertising campaigns, launches them and then runs them autonomously. The safeguard is the state in which a launch arrives: every new campaign starts paused. According to the listing, this means nothing goes live without the user, who sets the strategy and approves the moves.

Campaigns are created through conversation instead of through dashboards. The user states an objective, and Adspirer converts it into well-structured campaigns, ad sets and ads. The listing's sample objective is "more purchases under a $30 CPA", where CPA is cost per acquisition, the average amount spent to obtain one conversion such as a purchase.

Work continues after launch. On the money side, the listing describes four ongoing duties. Adspirer manages bids and bid strategies. It paces spend, spreading it so that budgets land where the user wants them. It moves money toward whatever is converting. It also flags anything that needs a human call.

The division of labor in Adspirer Social Ads therefore has two parts: the user supplies the goal and the approvals, while the agent builds the campaign structure and handles the continuing adjustments to bids and budgets.